Mounting one shared folder into every container looks simpler to a developer who connects a piano-repair workshop's job database to claude.ai. The reference Compose file for a Claude Enterprise MCP tunnel gives the long-running services single files, because `mcp-proxy` (the stack's proxy) must not read the certificate authority (CA) key or the connect token.

* `mcp-proxy` gets `./data/tls.crt`, `./data/tls.key` and its own config file, and nothing else.
* `tunnel-client` is the only service with a file mount for `./data/connect-token`, alongside its config file.

Each is a bind mount with `read_only: true` and `create_host_path: false`:

```yaml
- {type: bind, source: ./data/tls.key, target: /data/tls.key, read_only: true, bind: {create_host_path: false}}
- {type: bind, source: ./data/connect-token, target: /etc/tunnel-client/connect-token, read_only: true, bind: {create_host_path: false}}
```

The first line belongs to the proxy and the second to the client. Only the `setup` service mounts all of `./data`.